**Schema review: storing effective settings in a reporting database**

A team proposed three tables to hold responses from the Claude Compliance API endpoint `GET /v1/compliance/organizations/{org_uuid}/settings`, which returns the settings in force for one organization. The reviewer left four comments.

**On the `organizations` table.** The draft seeded it with the parent organization plus its children. Only organizations linked under the parent can be queried at this endpoint, and the parent is not an accepted target. Leave it out of the set of organizations that the loader requests.

**On the join column.** The draft joined settings to chat records on `organization_id`, assuming a shared name meant a shared format. It doesn't:

| Record | Field | Form |
|---|---|---|
| Effective settings response | `organization_id` | Bare UUID |
| Organizations list | `uuid` | Bare UUID, same value |
| Activity Feed, chat, project records | `organization_id` | Prefixed with `org_` |

Join settings to the organizations list directly, and keep the prefixed identifier in a separate column.

**On the `settings` table.** The draft typed the value column as boolean. A response (top-level `type` `effective_organization_settings`) carries rows of `name`, `type`, and `value`, and `boolean` is only one of the possible types. The others are `integer`, `string_list`, `provisioning_mode`, and `data_retention`. Store `type` next to the raw `value` and let readers use it to decode.

**On the `api_keys` table.** The draft inserted the response's `api_keys` array once per organization, which duplicates data. The array lists all Compliance Access Keys of the parent organization and repeats unchanged across linked organizations, so deduplicate on each key's `id`. A loader that authenticates with a key for one organization sees only that organization's keys. Row counts also overstate live access, because deactivated keys (`is_active: false`) and keys holding only the retired `read:compliance_org_settings` scope remain listed for audit and cleanup.